Anthropic's initial prompt injection evaluation, first developed when the Claude in Chrome pilot was released, tests resilience against hidden malicious instructions. On August 26, 2026, Anthropic reported that no attack in it succeeded against Claude Fable 5, Claude Opus 5 or Claude Sonnet 5 in the Claude Cowork harness, even without the probes and classifiers that Anthropic adds as safeguards. The 0% success rate showed that the evaluation was saturated, so Anthropic retired it.